**Q: I run IT, and I'm comparing Claude Team with Claude Enterprise. Does either one give me a record of what users do, SCIM support, and a say in data retention?**

All three come with the Claude Enterprise plan, as security features that it adds on top of everything in the Team plan. The record you're describing is the audit logs feature, which captures key information about user actions, system events, and data access. SCIM, which stands for System for Cross-domain Identity Management, is included as well. For retention, Enterprise provides custom data retention controls. These three are part of a longer list of Enterprise security features that also contains the Compliance API, the Analytics API, customer-managed encryption keys, and US-only inference.